A solo in-house lawyer at a consumer app company wants to tighten how his assistant treats advertising language, and he wonders whether he has to know the exact name of the setting.

He does not. The `/product-legal:customize` skill in Anthropic's claude-for-legal repository takes either a section name or a plain description of the change as its argument; its hint reads `[section name, or describe what you want to change]`. He could type `/product-legal:customize Marketing claims`, or describe the adjustment in his own words after the command.

The skill's description also lists the phrases that call for it: "change my [thing]", "update my profile", "edit my framework", "retune my calibration" and "customize". A request worded like any of these is what the skill is meant to handle in the product-legal plugin.